With a stopwatch app open beside her editor, the developer of a plant-care chatbot times Claude's replies to guess whether the long botanical reference in her system prompt is being reused. The timings jump around and prove nothing.

The Claude API reports prompt caching activity in each response, so no guessing is required. In the C# SDK, two properties on `response.Usage` verify cache hits: `CacheCreationInputTokens` counts input tokens written to the cache, and `CacheReadInputTokens` counts input tokens read from it.

```csharp
Console.WriteLine($"created: {response.Usage.CacheCreationInputTokens}");
Console.WriteLine($"read: {response.Usage.CacheReadInputTokens}");
```

She can log both numbers across repeated requests whose system block carries `CacheControl = new CacheControlEphemeral()`. Tokens appearing under `CacheReadInputTokens` confirm a hit. The price of a cache read differs by model, so any savings estimate has to use the rate for the model she calls.